`client.files.upload` is the Python SDK method that uploads a file to the Claude Files API. Its `file` argument here is a tuple of filename, file object opened in binary mode, and MIME type. The returned object's `id` attribute holds the file ID.

```python
uploaded = client.files.upload(
    file=("document.pdf", open("/path/to/document.pdf", "rb"), "application/pdf"),
)
file_id = uploaded.id
print(file_id)
```